**Cooperation and Ongoing Review (Cyber Verification Program)**

Cooperation, a requirement at every access level of Anthropic's Cyber Verification Program (CVP), has three parts. The customer must investigate any abuse that Anthropic identifies within 48 hours, work with Anthropic to remediate it, and respond to misuse inquiries within seven (7) days. Ongoing Review is a companion requirement under which Anthropic may ask the customer for evidence that it complies with the program's security requirements. Both apply to individual grant holders too.